A cache probe may execute the project's tools. The probe is a scratch script that tests Claude API prompt caching by sending a representative request twice, and a representative request can carry the same tools that the application uses. When those tools mutate state, for example by creating tickets or writing files, the probe should be pointed at a scratch environment. It also spends real tokens, so it runs only with approval.